A developer building an internal audit dashboard for a logistics company wants each security control's row to show when someone signed off on it and what note they left. The notes column keeps coming back empty.

The Claude Compliance API returns this data from `GET /v1/compliance/organizations/{organization_id}/security_posture`. Each control has an `attestation` field, which is either `null` or an object with four fields. `state` (string or null) says whether the sign-off is in effect, `attested_at` is the RFC 3339 UTC time when it was made, `comment` holds the saved note, and `attested_by` identifies the person.

A `comment` has at most 2,000 characters, so the column can be sized for that. It is `null` in two cases: no comment was saved, or the top-level `comments_status` is something other than `available`. The dashboard should check `comments_status` before it labels a row as having no note.